**What are my options when the network proxy does TLS interception? Claude Enterprise MCP tunnel, planning stage.**

You pick one of two arrangements, and they differ in which tunnel tokens the forward proxy gets to read.

- **Exempt the tunnel client.** The proxy sees just the setup component's requests and the setup token. The connect token stays hidden. Two hostnames need an exemption, and Tenant Restrictions don't apply to the exempt connections.
- **Inspect all connections.** The proxy can read the setup token and the connect token. It needs WebSocket settings, and each MCP server should require OAuth.

The deciding question is trust. Full inspection is only for a forward proxy that you trust with both tokens; if you don't, exempt the tunnel client.